`INTENT.md` is written by `/code-modernization:modernize` in the code-modernization plugin and records what the person wants: the goal, the target and what must stay true. The `modernize-brief` command takes it as the plan's objective and never overrides it with a guess. Its goal also picks each phase's build command. A newer version of the same technology means `uplift`, a same-stack version bump. A rewrite in another technology means `transform`, a cross-stack module rewrite. A rebuild on a new architecture means `reimagine`, a greenfield rebuild. If `INTENT.md` does not exist, the assessment's pattern decides.